**Q: Practically speaking, how do I fold a subagent into my main agent and know whether it was a good idea?**

Anthropic's October 2026 recommendation is to do it one subagent at a time. Turn the subagent's prompts into skills and its API calls into MCP (Model Context Protocol) tools that the main agent can use. Then compare eval performance with and without the subagent, and use the result to decide which to keep. Anthropic warns against reading only the final score in that comparison: look at which individual tasks flipped. In one of its own tests on a sample support agent, a fold lowered latency while breaking a process that had been passing.